An allow rule such as `Bash(curl *)` can let unsandboxed commands skip approval while Claude Code's Bash sandboxing is on. It applies to matching unsandboxed retries, where Claude reruns a command outside the sandbox, and to matching excluded commands, which you have taken out of the sandbox. Other examples of commands that can skip approval are read-only excluded commands and, in `acceptEdits` mode, excluded filesystem commands such as `mkdir` and `touch`.